Before a creator-style ad for a backpack goes out, an agency account manager wants a second look at it. She has a storyboard and a rough edit, and she wonders whether the ad is ready.

The `ugc-compliance-qa` skill is meant for such a review. It belongs to UGC Video Ads Skills - Automations.app, an instruction-only plugin in the Claude marketplace for user-generated content (UGC) video ads. According to the listing, it reviews a UGC video ad script, storyboard, footage or edit for six things:

1. truthful claims
2. endorsements
3. disclosure
4. user consent
5. policy fit
6. production readiness

Because the listing names four kinds of material, the review can apply early, to a script or storyboard, or late, to footage or an edit. Her storyboard and her rough edit both fall within that range.